**Q: Which Claude compliance event fires when an identity provider gets added?**

Look for `org_idp_connection_created`. The Claude Compliance API returns this activity from `GET /v1/compliance/activities` when an identity provider (IdP) connection was added to the parent organization.

Two fields tell you which connection it was. `idp_connection_id` is the ID of the new connection and looks like "idpc_01Ab...". `display_name` is the name that the administrator gave the connection. The activity also has an `actor` field, and it can include `id`, `created_at`, `organization_id` and `organization_uuid`.

To list only these activities, filter by type:

```
GET /v1/compliance/activities?activity_types[]=org_idp_connection_created
```

A page can hold fewer than `limit` activities while `has_more` is `true`, so keep paging until `has_more` is `false`.